**Enforcing governance while the AI works**

Governance that happens in review cycles is often applied inconsistently, which is the pattern in the traditional software development lifecycle (SDLC). The AI-native SDLC moves enforcement to the moment the AI takes action. In Claude Academy's AI-native SDLC playbook, this shift belongs to the Deploy stage, and the mechanism that serves as the approval gate is the hook.